"Mapping Your Teaching Context" is an exercise in Lesson 1 of Claude Academy's course on teaching AI Fluency, with an estimated time of 10 minutes. The educator holds a conversation with Claude or another preferred AI assistant. The exercise helps the educator establish their teaching context and explore how each approach to teaching the AI Fluency Framework (linear, non-linear, focused or two-loops) might work for their students.